Choosing `native-tls` swaps the TLS implementation of the Anthropic Rust SDK: the SDK uses the system's TLS library in place of rustls. TLS is the protocol that encrypts the connection to the Claude API. Like the other optional parts of the beta `anthropic` crate, `native-tls` is a Cargo feature, enabled this way:

```bash
cargo add anthropic --features native-tls
```